Priya leads a small backend team whose company already runs on Google Cloud. Three engineers have each been bookmarking scattered blog posts about calling Claude, and she wants one ordered path that everyone can follow.

Claude Academy offers a course that fits: "Claude with Google Cloud's Vertex AI". It is listed under Courses and is organized into these modules, in order:

1. Accessing Claude with the API
2. Prompt evaluation
3. Prompt engineering techniques
4. Tool use with Claude
5. Retrieval Augmented Generation
6. Features of Claude
7. Model Context Protocol
8. Agents and workflows
9. Final assessment

The first module includes a lesson on Vertex AI setup, which matches her team's cloud. Priya can have the engineers start there and work down the list to the final assessment.